**The IP Allowlist reference's status 400 errors**

The Claude API's beta IP Allowlist reference, which covers reading and replacing an organization's list of IP ranges, defines six errors with HTTP status 400:

```
ip_allowlist_cannot_remove_last_range
ip_allowlist_duplicate_range
ip_allowlist_range_too_broad
ip_allowlist_too_many_changes
ip_allowlist_too_many_ranges
ip_allowlist_would_lock_out
```

Every one of them has an `error_code` and a `details` object, and the `details` object repeats the same `error_code`.